# Decision guide: answering the /ship card in VS Code and the Desktop app

Claude Code's `/ship` command can commit your work, push the branch, open a pull request, and have Claude review it. In the VS Code extension and in the Desktop app's Code tab, it can first show a card and wait for your answer before the commit and the push.

**Choose Allow** when the change is finished. `/ship` commits, pushes, and opens the pull request, and Claude's review follows.

**Choose Deny** when you aren't ready. `/ship` ends there and no review takes place. Deny has no effect on a watch, which is Claude's ongoing work on a pull request: one that is already running continues.

**Choose Allow, and don't ask again** when you don't want the card for this repository. VS Code can show this option, and it requires Claude Code v2.1.347 or later. The run proceeds as it would with Allow, and a `Ship` allow rule for the repository is saved in your user settings. Removing the `Ship` rule in `/permissions` makes `/ship` ask again.

**Open the pull request yourself** when you need a draft, a pull request from a fork, or the repository's template. The same applies when `/ship` doesn't push for you. In both apps it skips the card, along with its own commit and push, in some cases, such as a public repository or sandboxing turned on. Commit on a branch other than the default one and run this in your shell:

```bash
git push -u origin <branch>
```

Open the pull request on your host next. Then type `/ship` at the Claude Code prompt, or `/steward` when Claude has reviewed the change already.